An instructional coach collects impressive AI-assisted lesson plans in a shared folder and hopes that colleagues will improve by looking at them. Teachers admire the plans, but when she asks how one was made, nobody can explain the choices behind it or repeat them on a new topic.

The lesson "Tying it all together," part of Claude Academy's AI Fluency for K-12 Educators course, points to what the folder is missing. The skill that an educator builds with the 4D workflow of Delegation, Description, Discernment, and Diligence is owning the process, not the output. The lesson's exercise reflects this: educators finish with a usable output and also a record of how they got there. The coach can have teachers keep that log, noting how they framed their requests and what they kept, changed, or threw out and why.